**My MCP App loads the SDK from a CDN. Do I swap my import when adding tool handlers?**

I'm adding `onlisttools` and `oncalltool` so Claude can change my app's UI. The example I'm copying starts with this, so I figured I should replace my CDN import with it:

```ts
import { App } from "@modelcontextprotocol/ext-apps";
```

**Answer:** Leave your CDN import where it is and drop that line. It imports the MCP Apps SDK by package name, which a browser can't resolve without a bundler.

The handlers are the route to use for a view (a rendered instance of your app's UI in Claude) that loads the SDK from a CDN. You still pass `{ tools: { listChanged: true } }` as the second argument to the `App` constructor. App tools aren't available in every organization or conversation.